What changes for the agents of a font-preview service once outbound traffic passes through a proxy? They fetch typeface files from several sites, so the team wants a checklist before the switch.

With the egress gateway (`cma-egress`) on, self-hosted Claude Managed Agents places two limits on sandboxes. They have no route to the internet except the gateway, and the gateway connects only to hosts named in the server's `egress.allowed_hostnames` setting.

The checklist follows from those limits. Write down every host that the agents' commands download from, and put each one on the list. Use exact public hostnames, such as `api.github.com`, because wildcards aren't allowed. A host left off the list is a host that the gateway won't connect to. If the team built its own sandbox image, that image must start the worker through `cma-with-egress`.